**Automatic approvals that seem to be missing from the logs**

Ravi, a platform engineer at a game studio, wants to count the Cowork tool calls that were decided automatically. He looks for a matching value in `source` and finds none among the six.

Auto mode, shown in Cowork as **Automatically approve**, uses a classifier to decide tool calls. In Cowork's OpenTelemetry monitoring (Team and Enterprise plans), a `tool_decision` event has `classifier_verdict` in two cases: the Auto mode classifier decides the call, or Cowork denies the call because the classifier gives no verdict. Any event with that attribute reports `source` as `"config"`.

Ravi therefore filters on the presence of `classifier_verdict`. The count will not cover all Auto mode activity, because some Auto mode calls have no `classifier_verdict`. Claude Desktop 3.1623.0 and later send the attribute.